A sales operations analyst set up a recurring report in Claude Cowork some time ago and now forwards it unread. When a manager asks how he knows it is still right, he has no answer.

Anthropic's curriculum for Claude Cowork includes Discernment checks, questions for evaluating what Claude gives back. His case falls under the Lasting level, which covers scheduled workflows and multi-step automations. The check there is: when did you last verify this workflow still produces good work?

Two other checks cover the rest of his use. At the Basic level, for output from an initial prompt, he asks what would make it wrong before he uses it. At the Middle level, which covers connectors, plugins and skills, he asks whether the connector pulled what he actually needed or just what was easy to find.